A team that wants MCP tool search in Claude Desktop on 3P needs an LLM gateway that accepts what the feature adds to requests, including a value in the `anthropic-beta` header and `tool_reference` content blocks. Two gateways are known to pass both of these on to the provider. One is Cloudflare AI Gateway, and the other is LiteLLM when it runs in passthrough mode.